**Q: Should Claude write my customer interview questions, or should I?**

You write the first draft. An exercise in Anthropic's guide "The Founder's Playbook: Building an AI-Native Startup" recommends drafting the questions by hand and then asking Claude to audit them. The audit request is specific. Claude should flag any question that is:

- leading,
- future-facing,
- too broad, or
- likely to produce a socially desirable answer rather than an honest one.

The guide's example of a future-facing question is "would you use something like this?", which it contrasts with "tell me about the last time you dealt with this problem." After the audit, ask Claude to suggest a follow-up probe for the two or three moments in the interview most likely to generate deflection.